**Appending versus editing: async tools, caching and preserved thinking**

In the Claude Messages API, an async tool call can continue while the conversation moves on. The application sends a running result while the work is in progress and a late result when an outcome arrives further into the conversation. A wait tool, declared in `tools`, lets Claude wait for such a call. Two other features, prompt caching and preserved thinking, are sensitive to changes in earlier content, and both are supported with async tools.

Position explains why. A late result joins `messages` at the end, which usually leaves everything already cached untouched. Preserved thinking applies a prefix check to the conversation, and both running results and late results pass it because they are new content at the end.

Changing what came earlier is a different matter. Edits that can fail the prefix check include the following:

- adding the wait tool entry, or editing an existing one
- editing a result that sits before a response containing a thinking block
- after a compaction summary, dropping or editing a call that was still running at that point, or that call's latest result before it

What happens after a failed check isn't uniform, since the outcome depends on the model.

The wait tool appears on both features' lists of hazards. Introducing it midway alters `tools`, which invalidates the prompt cache, and the same addition can fail the prefix check. An application that declares the wait tool on its first request and leaves the entry unedited avoids that cause of both problems.